`ZOOM_MEETING_PASSWORD` holds the meeting passcode for a macOS app built on the Zoom Meeting SDK. The Zoom plugin's macOS Meeting SDK reference, found in Anthropic's knowledge-work-plugins repository, labels it "Conditional" rather than always required, unlike `ZOOM_SDK_KEY`, `ZOOM_SDK_SECRET` and `ZOOM_ROLE`, which it marks as required. Its value comes from the Zoom invite details or from the Meetings API.